`org_security_control_attestation_updated` is the activity type that Security posture uses in the Activity Feed of Anthropic's Compliance API. These activities record changes to attestations, which are a person's recorded statements about a security control (one recommended setting or practice). Any integration that reads all of `GET /v1/compliance/activities` is receiving this type already. The one condition concerns the `activity_types[]` query parameter: if the integration uses that filter in a way that leaves the type out, the activities do not arrive.